**Q: One transcript page backs up the last of three things the witness said. Surely one cite for the whole impeachment point is close enough for the litigation-legal deposition-prep skill?**

It isn't. The deposition-prep skill in Anthropic's litigation-legal plugin requires that a pinpoint cite, a citation to a specific spot such as a transcript page, support the whole proposition. If the point is that the witness said X, Y and Z and the cite supports only Z, Claude is told either to narrow the proposition or to split the cite, as in "said X (Tr. p. 10), Y (Tr. p. 12), Z (Tr. p. 15)". The skill explains the risk of a partial cite: opposing counsel asks the witness to read more of the surrounding transcript, and the confrontation falls apart.